Exporting a fresh Windows configuration, a device administrator spotted what looked like a duplicate: two keys for the allowed network hosts. She was about to delete one, since a few branch-office PCs on old builds were already confusing enough.

Both keys belong there. Claude Desktop v19.56994.1 (2026-12-22) changed the Setup window's macOS and Windows exports, and the policy templates, for third-party (3P) deployments. A setting with a newer name now appears under both names. For example, `allowedEgressHosts` is the new name and `coworkEgressAllowedHosts` is the old one.

Versions before 19.28495.0 read only the old name, so her older PCs would miss a value that exists only under `allowedEgressHosts`. She leaves both entries in place and keeps both values the same. Whenever she edits the host list under one name, she makes the identical edit under the other.